# Disable, Revoke, Delete or Archive: A Comparison for Anthropic's Organization API

Anthropic's beta Organization API uses a different verb for each kind of resource that an administrator might want to take out of use. API keys are disabled or revoked, external key configs are deleted, and federation issuers and federation rules are archived.

| Resource | Action | Request |
|---|---|---|
| API key | Disable | `POST /v1/organizations/api_keys/{api_key_id}/disable` |
| API key | Revoke | `POST /v1/organizations/api_keys/{api_key_id}/revoke` |
| External key config | Delete | `DELETE /v1/organizations/external_keys/{external_key_id}` |
| Federation issuer | Archive | `POST /v1/organizations/federation_issuers/{federation_issuer_id}/archive` |
| Federation rule | Archive | `POST /v1/organizations/federation_rules/{federation_rule_id}/archive` |

The two API key actions differ in whether they can be reversed. Disabling turns a key off only until someone enables it again, which is done with `POST /v1/organizations/api_keys/{api_key_id}/enable`. Revoking turns the key off for good, and it can't be undone.

Of the five actions, deleting an external key config is the only one that uses the `DELETE` method. It is sent to the config's own path with nothing after the ID. The other four are `POST` requests whose last path segment names the action.

For both federation resources, the archive path is the update path with `/archive` added. An issuer is updated with `POST /v1/organizations/federation_issuers/{federation_issuer_id}`, and a rule is updated with `POST /v1/organizations/federation_rules/{federation_rule_id}`. Updating or archiving either one requires an OAuth access token with the `org:admin` scope, and an Admin API key is not accepted.